TypeScript LSP, the TypeScript/JavaScript language server plugin for Claude Code, showed 212,522 installs on its listing in the claude.com plugin marketplace. That number was the count displayed in the listing's "Installs" field. The plugin provides go-to-definition, find references and real-time error checking for TypeScript and JavaScript projects, using a language server that runs in the background.